Add RBAC Group Member is a beta endpoint of the Claude API that adds a User to an RBAC Group. The call is a POST request:

```
POST /v1/organizations/rbac_groups/{rbac_group_id}/members
```

The group is identified in the path, and the User is identified by `user_id` in the request body. Only Claude Enterprise organizations can use the endpoint. It cannot change the membership of a group that an identity provider provisioned, meaning a group with source type `"scim"`.